**Q: Is the Product Hunt plugin for Claude read-only? I assumed it just lets you look things up.**

It does more than look things up. The Product Hunt plugin's Claude marketplace listing says you can "Create and manage launches and hunts right from your assistant." The listing addresses two kinds of people here: those who have built something new, and those who have found a tool they think the world should know about. Either can use the plugin to share the product with the Product Hunt community. These sharing features sit alongside the research features, such as comparing tools by community reviews and exploring past launches.